Keisha administers Claude for Government for a city library system. She has been treating Chat, Advanced file analysis, and Cowork in Claude Desktop as three separate decisions and would prefer to make one.

The **Claude Desktop home** setting on the Config page fits. Release 2026.09.16.1 added it to set those three features in Claude Desktop together, and it needs Claude Desktop 1.52386.0 or later, so she should confirm that staff machines meet that version.

Release 2026.10.21.1 extended it with a **Chat only** choice, which gives members Chat without Advanced file analysis or Cowork. That release also carried a breaking change: where a setting enforced at a higher level conflicts with the choice, members on Claude Desktop 1.52386.0 or later may lose Chat, Advanced file analysis or Cowork after a required relaunch.